The self-serve data starter instruction in Anthropic's Claude Tag guide for startups is a message posted in a Slack channel, and it opens with "@Claude remember for this channel:". It tells Claude to answer from the team's governed models and from the definitions kept in a data skills repo. Data not covered there should be called unvalidated instead of guessed at, and when a metric's definition is unclear Claude should ask which one is meant. The instruction also fixes the order of a reply: the answer first, then the number, what's driving it, and any caveat.